**If our servers are busy with regular turns, is any capacity set aside for subagents? We run self-hosted Claude Managed Agents on Postgres.**

There is. With `store.backend: postgres`, `scheduler.max_concurrent_turns` sets how many turns one server runs at once, and the server holds additional slots that only subagent turns can use. The number of extra slots is one quarter of `scheduler.max_concurrent_turns`, with a floor of `4`.

At the default of `128`, a server can run 128 turns plus 32 subagent turns. A setting of `8` would give 4 extra slots, because a quarter of 8 falls under the floor. Agents in dynamic workflow runs have a limit of their own, equal in size to `scheduler.max_concurrent_turns`.